**If I switch off personal environments for Claude Code cloud sessions, running sessions get killed instantly, right? And I assume Owners like me are exempt?**

Neither is correct. A session already running in a personal environment (an Anthropic-hosted environment that belongs to one person) can keep going until it's idle. After that it can't run commands or reach its files, so ask everyone to push their work before you make the change.

Owners get no exemption. While personal environments are off for your Team or Enterprise organization, three things can't start in one, even if it belongs to an Owner: new Claude Code cloud sessions, runs of cloud scheduled tasks, and project threads.